**`claude auth status --text` and the `Sign-in` line**

`claude auth status --text`, run in your shell, shows when the claude.ai login that Claude Code is using will end. In Claude Code v2.1.318 or later, the output includes a line that starts with `Sign-in`:

```text
Sign-in ends: between 2026-11-20 and 2026-11-23 (2026-11-23T17:04:11.000Z)
```

That line doesn't always appear. It is left out when the credential is something other than a claude.ai login, and also when no date is known.